**A coding agent and a one-shot Q&A bot: which gains from outside planning?**

The coding agent does. Its long runs consist largely of mechanical turns, yet the plan behind them matters greatly, and the same holds for computer use and multistep research pipelines. A single-turn Q&A bot has nothing to plan. Two other setups also gain less: a pure pass-through model picker whose users set their own balance of cost and quality, and work that demands the stronger model's full capability at every turn. These are the fit criteria for Claude's advisor tool (beta), in which a cheaper executor model consults a stronger advisor model.